# Go/no-go guide: can your project run on Claude Managed Agents?

Four questions settle whether a project fits the current availability of Claude Managed Agents. Take them in order, since an early "no" makes the later ones moot.

**1. Is a beta feature acceptable?** Managed Agents has beta status, and its beta header is `managed-agents-2026-04-01`.

**2. Which platform will you call?** Two are supported, the Claude API and Claude Platform on AWS, and the feature is in beta on each of them.

**3. Is your exact model ID supported?** Compare the full string, not just the family name.

| Family | Supported model IDs |
| --- | --- |
| Fable | `claude-fable-5-2`, `claude-fable-5-1`, `claude-fable-5` |
| Mythos | `claude-mythos-5-2`, `claude-mythos-5-1`, `claude-mythos-5`, `claude-mythos-preview` |
| Opus | `claude-opus-5-6`, `claude-opus-5-5`, `claude-opus-5`, `claude-opus-4-8`, `claude-opus-4-7`, `claude-opus-4-6`, `claude-opus-4-5-20251101` |
| Sonnet | `claude-sonnet-5-6`, `claude-sonnet-5-5`, `claude-sonnet-5`, `claude-sonnet-4-6` |
| Haiku | `claude-haiku-5-5`, `claude-haiku-4-5-20251001` |

**4. Does the retention model suit you?** Sessions are stateful resources, so a transcript persists until you delete it. Managed Agents is not eligible for zero data retention (ZDR). A single exception applies: self-hosted Managed Agents under Legacy ZDR.

Once all four answers are favorable, decide how the team will watch its sessions. Developers and Admins can inspect what an agent did in the Claude Console session viewer with no code at all, and nobody else has access to that viewer. A team that wants turns, model requests, and tool uses in its own observability platform sets up OpenTelemetry tracing.